**Getting a link to a Claude chat**

*How do I send a Claude conversation to a friend as a link?*

Open the chat and click "Share" in its upper right corner. A pop-out appears with a second "Share" button, and clicking that one creates the shareable link. What your friend opens is a snapshot of the conversation. Keep in mind that access follows the link itself: once the chat is shared, anyone who has the URL can view the snapshot, not only the person you sent it to. Team and Enterprise users are the exception, because those plans don't allow public chat sharing.